Calls to encryption key routes on Claude Models on Google Cloud (Anthropic managed) are always logged, while calls to the messages route aren't logged until you change a setting. The route's log type in Cloud Audit Logs explains the difference. Encryption key routes, and some organization-level routes missing from the IAM permissions page, fall under Admin Activity logs, the always-on type. Most routes, among them messages, files, batches, models, skills, and Claude Managed Agents resources like credential vaults, fall under the type that starts disabled, Data Access logs.